`ghcr.io/anthropics/devcontainer-features/claude-code:1.0` is the identifier of the Dev Container Feature that installs the Claude Code CLI, which comes from the GitHub repository anthropics/devcontainer-features. Using it in a devcontainer means adding the identifier to the `devcontainer.json` file, as a key inside `"features"` with an empty object as its value:

```json
"features": {
    "ghcr.io/anthropics/devcontainer-features/claude-code:1.0": {}
}
```